Interrupted sessions, Claude switching on unexpectedly, and replies in front of Slack guests are the side effects to look for when pushing Claude's Slack settings from version control. Each has its own cause. Running sessions can end when the guest policy, the rule for Claude's behavior while a guest is present, gets a different value. Claude can come on when a stored `false` is cleared. It can answer with a guest in the channel once a `restrict` policy is cleared. Scan the pending diff for all three before syncing with the Claude Tag API, a beta for Claude Enterprise organizations only.